The Early Reachability Audit, kept in the file `early-reachability-audit.md`, is stage 2 of the pipeline run by the attack-surface-analysis skill in the Claude Security plugin for Claude Code. The plugin lives in the anthropics/claude-plugins-official repository, and the rules in the skill's SKILL.md bind this stage. It instructs Claude to map sensitive and complex code paths that can be reached pre-authentication, 0-click (with no action by the victim), or before the protocol state transition that should gate them. A path is mapped regardless of the configuration it requires.